**Q: Every week I retype the same long set of instructions into Claude Code to draft release notes, and two coworkers keep their own slightly different copies. Is there a better way?**

Turn it into a skill, which packages those steps as a reusable slash command defined in a `SKILL.md` file. A skill is the right fit when you repeat the same multi-step prompt regularly and want the whole team to be able to reuse it. Release notes are one typical case, and so are pre-commit checks, standup summaries and PR descriptions. Claude Code can write the skill for you from a plain request:

```
make me a /[name] skill that [steps]
```

Anyone who clones the repository gets the skill.